**Can I rely on Workspace Limited Developer to keep someone from reading Claude Managed Agents sessions?**

Only against accidents. The role's restrictions exist in the Claude Console interface alone, where they help keep a member from stumbling onto session content. They aren't a security control, and they don't apply to the API. A Workspace Limited Developer can create and manage API keys, and with an API key or after `ant auth login`, that member has the same access as a full Workspace Developer. If your requirement is that the person must be unable to reach session content in a Claude Platform workspace, this role doesn't meet it.